**Q: If I haven't hooked up PayPal or Square, those totals just get left off the revenue part of my Business Pulse, right? And what else shows up there?**

Right. The business-pulse output template in Anthropic's Small Business plugin marks the PayPal and Square totals under Revenue & Sales as "omit if not connected." The same part of the report shows 7-day settlements, with an arrow and a percentage change against the prior 7 days. Below that comes a list of unusual transactions, each with an amount, a counterparty and a status of failed, pending or large. When none turn up, the report states "No unusual transactions this week."